**Q: What's the overall shape of a tool-calling loop with Claude in Go? When do I stop, and should each tool result be its own message?**

With the Anthropic Go SDK, each pass calls `client.Messages.New` with `Tools`, appends Claude's reply, and collects one result per `anthropic.ToolUseBlock` (a tool call). Stop when a pass yields no results. Otherwise send them together in one user message and repeat:

```go
for {
	message, err := client.Messages.New(context.TODO(), anthropic.MessageNewParams{
		Model:     anthropic.ModelClaudeOpus5_6,
		MaxTokens: 1024,
		Messages:  messages,
		Tools:     tools,
	})
	if err != nil {
		panic(err)
	}
	messages = append(messages, message.ToParam())

	toolResults := []anthropic.ContentBlockParamUnion{}
	for _, block := range message.Content {
		if _, ok := block.AsAny().(anthropic.ToolUseBlock); ok {
			output := runTool(block.Name)
			toolResults = append(toolResults, anthropic.NewToolResultBlock(block.ID, output, false))
		}
	}
	if len(toolResults) == 0 {
		break
	}
	messages = append(messages, anthropic.NewUserMessage(toolResults...))
}
```

`runTool` is a simplified stand-in for your own code; a real one also decodes the call's input.